Before reporting a saved court filing named `Motion "Final".pdf`, a docket-tracking agent's helper function wraps the location in quotes and adds backslashes of its own. Remove that step. In the browser use tool (`browser_toolset_20260801`), download entries travel in a `browser_state` block's `state_changes`, and the API itself surrounds `url`, `path` and `error` with double quotes and escapes any double quotes and backslashes inside them. Supply the values without pre-escaping.

Point the helper at the limits on these fields instead:

- `download_id`, `url`, `path` and `error` may each be at most 4,096 characters.
- None of those four may contain control characters or Unicode line or paragraph separators.
- `download_id` must be non-empty.
- `size_bytes` must be a non-negative integer.

These values render into text Claude reads, so treat `url`, `path` and `error` as untrusted even when they satisfy the limits.